**Q: I forgot to send my key to the Compliance API and got a 404. Shouldn't missing credentials be a 401, like everywhere else I've worked?**

On most Compliance API endpoints it is a 404. A request with no key, or with a key of a type other than a Compliance Access Key (`sk-ant-api01-...`) or Admin API key (`sk-ant-admin01-...`), gets a 404 known as "Request not authenticated". The organization settings endpoint and the Security posture endpoint are the exceptions to that rule. Separately, a flagged message read that sends an access token needs no key.

The 401 for keys covers a key of one of those two types that fails to authenticate. When a 404 surprises you, confirm that your client sent a key and that the key is the right type.